**What kinds of questions work well with the Benevity connector in Claude? I've enabled it and I'm staring at an empty chat.**

Two good starting points are interest-based discovery and local charity research. The Benevity connector lets Claude search Benevity's database of verified nonprofits, on paid Claude plans (Pro, Max, Ultra, Team, or Enterprise). For discovery around an interest, name the cause you care about:

```
Find nonprofits working on ocean conservation in the Pacific Northwest
```

For local research, ask about a need in a particular community:

```
What community organizations serve homeless populations in Denver?
```

Both prompts pair a cause with a place, and Claude can search on cause, location, or keyword.